**Would I have to write my own zsh completion function for `ant`, or find a community plugin?**

Neither is needed. `ant`, Anthropic's command-line tool for the Claude API, ships its own completion scripts, and the `ant @completion` command generates them for bash, zsh, fish and PowerShell.

In zsh, redirect the generated script to a file named `_ant` in the first directory of `fpath`:

```bash
ant @completion zsh > "${fpath[1]}/_ant"
```

One more step activates it. Either restart the shell or run this in the session you have open:

```bash
autoload -U compinit && compinit
```

Each shell has its own install command, so the zsh destination above does not carry over to bash, fish or PowerShell.